**Q: My Claude Code debug log has a warning that some of my OTLP variables were removed because of managed settings. Does that mean it's now gathering more data about my sessions, or less?**

Neither. The removal affects the destination of the OpenTelemetry data and leaves what Claude Code collects unchanged. On v2.1.217 or later, when your administrator sets an `OTEL_EXPORTER_OTLP_*` variable in managed settings, Claude Code discards developer-set variables that conflict with it at startup, and the warning records that. For example, if managed settings define `OTEL_EXPORTER_OTLP_ENDPOINT` and you had set `OTEL_EXPORTER_OTLP_METRICS_ENDPOINT`, your variable is dropped and the same metrics are delivered to the managed endpoint.